An expired JWT shows up in the Zoom Video SDK as code 1004, Auth_Expired_Token, an invalid JWT as 1003, Auth_Wrong_Token, and failed authentication as 1001, Auth_Error. Failing to join gives 3001, Session_Join_Failed; a required password gives 3008, Session_Need_Password; a wrong one gives 3009, Session_Password_Wrong. Calling an SDK method from the wrong thread produces 2, Internal_Error, while 7 is Invalid_Parameter and 0 is Success. These mappings come from the Linux troubleshooting guide in the Zoom plugin for Claude.